Assuming that an agent might be hijacked, and engineering the system around it to contain the damage, is how Outtake approached security for its Claude-based Recon Agent. The need arose because this autonomous cyber investigator holds a file system and bash while operating in adversarial environments. The design aims to keep the agent away from sensitive internals while leaving its work unhindered. It does not suit every agent, since security varies with an agent's purpose. Outtake's Jack Hayford described it as the most important problem in the build and called the solution a "blastbox."